**Q: I remember the Claude Tag docs allowing a minute of clock skew, so the sample gateway should tolerate a server clock that's slightly off, shouldn't it?**

It won't. Your memory of the documentation is accurate: the Claude Tag documentation allows up to 60 seconds of clock skew. The `claude-tag-wif-gateway-sample` is stricter and grants none, setting `leeway=0` in `gateway/auth.py`. Claude Tag identity tokens live 10 minutes, and the sample checks expiry with no tolerance added. For that reason its README tells operators to keep the gateway's clock synchronized.